# Comparison: what students may expect of `cold-call-prep` and what it claims

The `cold-call-prep` skill is part of the Law Student plugin in Anthropic's claude-for-legal repository. It predicts questions a professor may ask about an assigned case and drills the student on them. The skill lists four things that it does not do.

| Expectation | What the skill states |
|---|---|
| It acts as the professor | It predicts patterns only. The actual cold-call can go anywhere, and professors surprise. |
| It substitutes for the reading | It can't help a student who hasn't read the case, since the questions require text the student has absorbed. |
| It supplies the holding | It does not give the case's holding without first asking the student. |
| It anticipates niche questions | It does not predict jurisdiction-specific niche questions. |

The second and third rows concern the student's own work. The skill summarizes its drill-me pattern as "I ask, you answer," so the student needs to have read the case and attempts the holding first.

The first and fourth rows concern the reach of prediction. By default the skill works from general patterns of cold-calling. A student can adjust this when a professor has known hobby horses, meaning favorite topics. The skill says to capture them in the class notes in this file:

```
~/.claude/plugins/config/claude-for-legal/law-student/CLAUDE.md
```

With those notes in place, the skill can weight its predicted questions accordingly. If nothing is recorded there, general patterns remain the basis.